Five kinds of failing behavior in a Zoom integration share one entry point in the Zoom plugin for Claude: auth, API, webhook, SDK and MCP. When any of these is misbehaving and the user wants the candidate causes put in order of likelihood, together with steps for checking the fix, the skill intended for the situation is `debug-zoom`. It ships in the partner-built Zoom plugin in the anthropics/knowledge-work-plugins repository.